Prompt caching on Claude Opus 4.8 is billed at three rates, each per million tokens (MTok). A 5-minute cache write costs $6.25 / MTok, a 1-hour cache write costs $10 / MTok, and a cache read costs $0.50 / MTok. The read price equals 10% of the model's $5 / MTok base input price, a percentage that differs on some other Claude models.